CiteLLM, a PDF citation connector for Claude, includes an interactive viewer in which answers are tied to the passages they came from. Clicking any answer in the viewer jumps to its source in the PDF. CiteLLM says that this lets the user verify the answer in seconds instead of searching the document.